"Client-side checks" and "server-side checks" are the two terms used in announcements about the end of Claude Code's built-in Auto mode safety check on February 16, 2027. For administrators of Claude Desktop on 3P with Amazon Bedrock, "client-side checks" refers to the built-in safety check in Claude Code, which runs Claude Desktop's sessions. "Server-side checks" refers to the review of Claude's actions that the model provider performs.